Wallets with a zero balance and wallets that have no name are among the items Claude is told to surface by the TRES Finance plugin for Claude Code. The same review counts wallets overall, by type and per chain, separates active from inactive ones, sums fiat value over all of them, and uses the Added Date column to pick out recent additions. The playbook of the tres-report-analyzer skill defines this review for the TRES Organization Wallets report, whose type identifier is `INTERNAL_ACCOUNTS`.